Resistant hypertension takes two entries on a claim: I1A.0 is added, and I10 remains. Dropping I10 would be an error, because I1A.0 is an add-on code, meant to sit beside its base code rather than stand in for it. The icd10-cm-skill, which Anthropic ships in the Claude for Healthcare plugin for ICD-10-CM diagnosis coding, uses this pair to state its rule on add-ons.